**Wiping a folder by hand between plugin tests**

A marketplace for music-production plugins has an agent that unpacks and tests each submission. To stop one test's files from affecting the next, a developer wrote a script that empties the working folder between jobs, and it keeps missing things.

Self-hosted Claude Managed Agents has a pattern that replaces the script: sandbox per session. A poller claims sessions from the queue and launches a fresh sandbox for each one. It is the choice for stronger isolation, meaning a fresh filesystem, resource limits, or per-session network controls. The other pattern, in process, runs tool calls in one shared working directory.

The team doesn't have to switch workers, as the `ant` CLI worker and the Python, TypeScript, and Go SDK workers all support sandbox per session. A Helm chart is available for Kubernetes. The feature is in beta on the Claude API and Claude Platform on AWS (header `managed-agents-2026-04-01`).